# Decision Guide: Choosing a Zoom Phone Endpoint by the ID You Hold

Several Zoom Phone API endpoints for voicemail and Zoom Rooms differ in which identifier their path requires. This guide follows the endpoint inventory in the Zoom plugin's rest-api skill, found in the anthropics/knowledge-work-plugins repository. Prefix each path with `https://api.zoom.us/v2`. The names in parentheses are operation IDs, the labels Zoom's OpenAPI document gives each operation.

**You have a user ID and want that person's messages.** Call `GET /phone/users/{userId}/voice_mails` (`phoneUserVoiceMails`).

**You want voicemail for the account rather than for one user.** Call `GET /phone/voice_mails` (`accountVoiceMails`). No identifier goes in the path.

**You are working from a call log.** With the user ID and the value for `{id}`, call `GET /phone/users/{userId}/call_logs/{id}/voice_mail` (`getVoicemailDetailsByCallIdOrCallLogId`), which gets that user's voicemail details from the call log.

**You need to download the voicemail.** Use `GET /phone/voice_mails/download/{fileId}` (`phoneDownloadVoicemailFile`). This path asks for a file ID, so the voicemail ID is not the value to put there.

**You are surveying Zoom Rooms and hold no room ID.** Two lists are available. `GET /phone/rooms` (`listZoomRooms`) covers the rooms under a Zoom Phone license, and `GET /phone/rooms/unassigned` (`listUnassignedZoomRooms`) covers the rooms that lack a Zoom Phone assignment.

**You want to put a room on Zoom Phone.** Send `POST /phone/rooms` (`addZoomRoom`), which adds a Zoom Room to Zoom Phone using the same path as the first list.

Scopes are defined per operation and frequently use granular names. Once you have picked an endpoint, confirm its exact scopes on the Zoom API Hub operation page before you build against it.